The manager of a small pottery studio receives her monthly promotion plan as a formatted page and notices that a block of structured data came with it. She asks herself whether this is a second report she has to review.

It is not. In the content-strategy skill of Anthropic's Small Business plugin, the 30-day brief is delivered by default as a visual artifact, an HTML page in the house style. The structured JSON version of the brief, a machine-readable form, rides along with that page unchanged.

The skill describes the JSON as "an input to other skills, not a second deliverable." It exists for downstream tools. The studio manager reads and decides from the HTML page, and the JSON is what other skills in the plugin take in afterward.